**Can I just script our locked-down settings into the local config file on each machine?**

That won't lock them. In Claude Desktop on 3P, the desktop app connected to a third-party inference provider, users can edit the local configuration file. Settings they shouldn't change must come from the Enterprise Admin Console, an MDM profile, or a bootstrap server. The console alone doesn't keep a device on your settings, so pair it with `forceLoginOrgUUID` in a machine-level managed profile.

Timing matters too. Decide which settings are fixed, and set each one before the first user signs in. Afterward, take a test device and check which settings a user can still change.